Because a starter-pack recommendation "is only as good as the profile," unanswered setup questions are not allowed to vanish unnoticed. Claude keeps track of skips, shows them to the user before the profile is written and a pack recommended, and asks whether to fill them or leave placeholders. Any remaining placeholder should be a skip the user confirmed, fillable later through `--redo`. This is how the cold-start-interview skill of `legal-builder-hub`, in anthropics/claude-for-legal, handles gaps.